**Q: I assumed our Claude org's plugin settings only touch claude.ai and Cowork. Can a developer escape a Required plugin by using Claude Code?**

Not in sessions that sync their account plugins. **Required** is the availability value that keeps a plugin installed and always on, with no option for members to turn it off or remove it. When a Claude Team or Enterprise organization sets a plugin to **Required** in **Organization settings**, it stays on as well in Claude Code sessions that sync the member's account plugins.

The condition matters: this behavior applies to the Claude Code sessions that do that syncing. Plugin policy for the Claude Code command line is set through Claude Code's managed settings.